Claude Fable 5 running at lower effort often matched or exceeded the performance of earlier models running at their highest effort levels, according to Anthropic's own testing. Effort is a Claude setting, and lower values give a faster response. Anthropic reported the result in its July 16, 2026 article "Working with Claude Fable 5 in Claude Cowork."